Leaving Claude Models on Google Cloud (Anthropic managed) for the Google-managed offering requires a different SDK client in each language. Rust code drops `google_cloud::Client` for `vertex::Client`, and Ruby code drops `Anthropic::GoogleCloudClient` for `Anthropic::VertexClient`. In PHP, `Anthropic\Vertex\Client` takes over from `Anthropic\GoogleCloud\Client`. Java exchanges `GoogleCloudBackend` for `VertexBackend`. Go projects use `vertex.WithGoogleAuth()` where they had `googlecloud.NewClient()`. A C# project that created `AnthropicGoogleCloudClient` ends up with `AnthropicVertexClient`.